Last week a market analyst named Hana spent a long session with an AI assistant going through dozens of supplier reports and settling which vendors were reliable. Today she opens a new session and dreads feeding in every report again just to get back to the same conclusions.

The Meko plugin, listed in the Claude marketplace, addresses this in two steps. It saves AI conversations, and it extracts facts from those conversations into searchable memory. The stated purpose is that work from an earlier session doesn't have to be reprocessed from all the individual pieces of data. Had Hana's first session been saved in Meko, the facts drawn from it would sit in memory, where a later session could search for them instead of working through each supplier report a second time. The plugin's tools include memory_search.